Postman's 2025 State of the API report found that 69% of developers spend more than 10 hours a week on API-related work. It identified testing, development and documentation as the most time-consuming parts of that work. Anthropic's case study on Postman cites the finding when describing the manual API workload that Postman wanted to address.